**`videoHelper->startVideo()` in the Zoom Video SDK for Windows**

`videoHelper->startVideo()` starts the local user's own camera in the Zoom Video SDK for Windows:

```cpp
videoHelper->startVideo();
```

The call illustrates a rule in the Zoom plugin's `video-sdk/windows` skill: helpers control only your own streams. It does not display anyone else's video. To see other participants, an app must subscribe to their Canvas (where the SDK renders to the app's window) or their Pipe (where the app receives YUV frames).